The threads API of Claude Managed Agents (beta) lives under `/v1/sessions/{sid}/threads` and works on the threads of one session, each thread being one agent's separate event stream and conversation history. It has five operations:

```
GET  /v1/sessions/{sid}/threads                 list threads
GET  /v1/sessions/{sid}/threads/{tid}           retrieve one
POST /v1/sessions/{sid}/threads/{tid}/archive   archive
GET  /v1/sessions/{sid}/threads/{tid}/events    list thread events
GET  /v1/sessions/{sid}/threads/{tid}/stream    stream thread events
```

`{sid}` stands for the session ID and `{tid}` for the thread ID. Only the archive operation is a `POST`; the remaining four use `GET`.